**Q: I'm new to the Zoom Windows Meeting SDK and reading the `QualityMonitor` example in the Zoom plugin for Claude. How bad does a connection have to get before it complains?**

The example counts a `ConnectionQuality` value (the SDK's enum of quality levels) as poor when it is `<= Conn_Quality_Bad`. Its `CheckQuality()` method tests video and audio separately, and one poor direction, send or receive, is enough to print that medium's warning:

```cpp
if (videoSend <= Conn_Quality_Bad || videoRecv <= Conn_Quality_Bad) {
    std::cout << "[!] Video quality issues detected" << std::endl;
}
if (audioSend <= Conn_Quality_Bad || audioRecv <= Conn_Quality_Bad) {
    std::cout << "[!] Audio quality issues detected" << std::endl;
}
```

The four variables hold the sent and received quality for video and audio. Because the two checks are independent, one call can print either warning, both or neither.